**Where app-level events appear**

Failed sandbox and policy checks, local connector tool calls, token limit hits and EDR extension installs are reported by the desktop application itself in the OpenTelemetry export of Claude Desktop on third-party (3P). The check failures are named `desktop_ssh_sandbox_check_failed`, `desktop_ssh_policy_check_failed` and `desktop_local_policy_check_failed`. Connector calls appear as `builtin_m365_call`, and a reached token limit as `custom3p_token_limit_reached` from version 20.12914.0. EDR installs end in `lam_vm_edr_extension_install_completed` or `lam_vm_edr_extension_install_failed`. All of these belong to the stream whose `service.name` is `claude-desktop`, and its log level is controlled by `otlpDesktopLogLevel`.